**Members-only tool connections in Claude Tag**

A members-only tool connection in Claude Tag is a tool connected to one private channel alone. It is set up the same way tools are connected to a public channel. Two limits apply once it is in place. First, only members of that private channel can have Claude use the tool. Second, Claude can do only what the account created for it is allowed to do, and that account is kept to the least access the work needs.